**Q: Can't Linear just talk to a Claude Managed Agent directly? Running my own server in the middle seems unnecessary.**

Today it can't. The setup guide for the Linear × Claude Managed Agents quickstart calls the bridge mandatory for now, because Linear's Agent Platform and Managed Agents share neither a wire format nor credentials. Something has to hold both sets of keys and translate in each direction, and that something is the bridge service. On the way in, it turns a Linear @mention into a `user.message` for the agent. On the way out, it turns the session going idle into a comment on the Linear issue.